**Minimum builder calls for MCP on a Managed Agent, Java SDK?**

You need two calls on `AgentCreateParams.builder()`, linked by a shared name. The first, `addMcpServer`, declares the MCP (Model Context Protocol) server by giving it a name and a URL. The second, `addTool`, adds an MCP toolset whose `mcpServerName` repeats that name. For GitHub's server, the string `"github"` appears in both places:

```java
.addMcpServer(BetaManagedAgentsUrlMcpServerParams.builder()
    .name("github")
    .url("https://api.githubcopilot.com/mcp/")
    .build())
.addTool(BetaManagedAgentsMcpToolsetParams.builder()
    .mcpServerName("github")
    .build())
```

The finished params go to `client.beta().agents().create(...)`. Neither call carries a credential, since authentication for the server comes from a vault that the session attaches.